Reasoning across clinical documentation as a trained abstractor does is the task that Carta Healthcare gives to Claude. An abstractor is a trained person who reads patient charts and produces registry-ready data from them, a process known as clinical data abstraction. Carta Healthcare's software platform for this work, which Anthropic covered in an article dated April 8, 2026, is named Lighthouse.